**`config.type` and container ownership in Claude Managed Agents**

`config.type` on a Claude Managed Agents (beta) environment decides who operates the container where tools execute. With `"cloud"`, Anthropic handles the container's lifecycle, hardening and networking. With `"self_hosted"`, all three are the developer's job, while the agent loop stays on Anthropic's orchestration layer. Run a self-hosted container as a non-root user, give it a read-only root filesystem, and drop capabilities.

```python
client = anthropic.Anthropic()

environment = client.beta.environments.create(
    name="self-hosted", config={"type": "self_hosted"}
)
```

In this Python SDK call, `{"type": "self_hosted"}` is the whole config, with no networking sub-fields to set.